**Evidence to gather before switching production traffic**

Deciding whether a Claude API application is ready to leave extended thinking takes a trial on real requests, done ahead of the traffic move. The trial answers three questions relative to the earlier results: are the answers as good, how has latency changed, and how many tokens go to thinking under adaptive thinking? The third question is answered by a response field, `usage.output_tokens_details.thinking_tokens`.